A Claude user does not have to pick a single personalization method. Account-wide preferences, context for one project and a customized response format can be set up together, or any one of them can be used alone. The features involved are Instructions for Claude, project instructions and skills, and all three work separately or combined, depending on what the user needs.